`https://pivot.claude.ai` is the origin of the Claude for M365 task pane, which posts telemetry from each user's browser directly to your custom OpenTelemetry collector. Every export is therefore a cross-origin request. The endpoint must answer the `OPTIONS` preflight with `Access-Control-Allow-Origin` covering `https://pivot.claude.ai` and `Access-Control-Allow-Headers` covering `Content-Type` plus any headers you configure, such as `Authorization`. It must also return the same `Access-Control-Allow-Origin` header on the `POST` response.